**Q: Reviewing a teammate's Python pull request for Claude Sonnet 5.6. What should I look for in the response parsing and the tool loop?**

Look for position-based access first. Any Claude Sonnet 5.6 response can begin with `thinking` blocks, so `content[0].text` breaks whenever one comes first. The code should choose blocks by `type`:

```python
for block in response.content:
    if block.type == "text":
        print(block.text)
```

Next, read the part of the tool-use loop that sends the assistant's turn back to the Messages API. Every `thinking` block has to go back unchanged, and that includes empty ones. Flag any filter that discards blocks for having no text, because on Sonnet 5.6 a `thinking` block has only a signature by default.